One streaming component serves four screens in a genealogy research app, and each wants a different amount of Claude's working shown. The developer has been slicing and hiding text on the client to fake the variations.

The Claude API's thinking `display` setting decides what streamed `thinking_delta` events carry:

| `display` | Event content |
| --- | --- |
| `"summarized"` | Summary text, on some models only after the reasoning ends |
| `"omitted"` | An empty string, in at least one event |
| `"updates"` | Text in progress update blocks, an empty string in reasoning blocks |
| `"titles"` | One thinking title in each event that has text |

Claude Opus 5.6 and Claude Sonnet 5.6 send each block's summary late, after that block's reasoning ends, so a live heading there should use `"titles"`. The component should tolerate empty strings, and under `"titles"` treat each event with text as one complete title.